A translator of legal-style templates at a franchise consultancy keeps abbreviating skill titles until colleagues can't tell them apart, and has cut a 1,300-character summary down to fit. The team asks whether the length caps are fixed.

On a self-hosted Claude Managed Agents server, the operator can adjust both caps on the fields of a skill's `SKILL.md` file. `skills.max_name_chars` (`CMA_SKILLS__MAX_NAME_CHARS`) sets the longest `name`. It starts at `64` and can rise no higher than `255`. `skills.max_description_chars` (`CMA_SKILLS__MAX_DESCRIPTION_CHARS`) sets the longest `description`, with a default of `1024`.

For this team, a name limit of `120` and a description limit of `1500` would make room for full titles and the original summary. The values go in the server's YAML settings file, and they apply after the servers restart.